For someone testing a Claude Code slash command's arguments by hand, Anthropic's plugin-dev plugin offers a script that prints what to type and what to expect, without executing the command. Its four cases cover no arguments, one argument, several arguments and special characters, and every one ends with "Manual test required":

```bash
echo "Test 4: Special characters"
echo "  Command: /$COMMAND \"value with spaces\""
echo "  Expected: Entire phrase captured"
echo "  Manual test required"
```

The script is test-command-arguments.sh, given in testing-strategies.md in the command-development skill.